An engineering manager wants his team to be asked before their coding assistant reads or changes a published page. He had a rule asking before web fetches and assumed it covered those pages. After an upgrade, the prompts for them stopped.

Since Claude Code 2.1.268, plain `WebFetch` deny and ask permission rules no longer apply to Artifact tool reads and updates. A deny rule blocks an action, and an ask rule gates it behind approval. The Artifact tool works with artifacts, the pages Claude can publish.

To block or gate those reads and updates, he needs one of these rules:

```
Artifact
WebFetch(domain:claude.ai)
```

He adds an `Artifact` ask rule. The domain-scoped `WebFetch(domain:claude.ai)` form would also work, while the plain `WebFetch` rule alone would not.